**All I know is roughly how many Claude API requests we send per day. Any formula for the prompt cache hit rate?**

With nothing but aggregate volume, approximate the traffic as Poisson arrivals:

```
hit rate ~ 1 - e^(-lambda·TTL)
```

Here lambda is requests per second, so convert your daily total first, and TTL is the cache entry's time to live, expressed in seconds to match. The same calculation in Python:

```python
import math

def approx_hit_rate(requests_per_second, ttl_seconds):
    return 1 - math.exp(-requests_per_second * ttl_seconds)
```

The result is an approximation meant for the case where volume is the only data you have. If your application logs request timestamps, simulate hits from the actual gaps between requests instead.